Deciding which tasks go to a person and which to AI, telling Claude clearly what is needed, judging the quality of what it returns, and keeping the collaboration responsible are four separate abilities. Claude Academy names them Delegation, Description, Discernment and Diligence, with Diligence coming last. Together these four competencies form the AI Fluency Framework, which learners study in "AI Fluency: Framework Foundations."